`agent_toolset_20260401` is the built-in toolset entry for a Claude Managed Agents agent, placed in the `tools` list of the Python SDK's `client.beta.agents.create`. Two keys configure it. `default_config` holds the permission policy for the toolset, and `configs` lists individual tools by name so each can be switched off. This entry uses the `auto` policy, under which a call can pause for your approval, and disables both web tools.

```python
{
    "type": "agent_toolset_20260401",
    "default_config": {"permission_policy": {"type": "auto"}},
    "configs": [
        {"name": "web_fetch", "enabled": False},
        {"name": "web_search", "enabled": False},
    ],
}
```